Availability of streaming refusals, where safety classifiers stop a Claude response mid-stream, depends on the API, though the behavior is always on in both. The Messages API has it for all models on the Claude API, Claude Platform on AWS, Amazon Bedrock, Amazon Bedrock (bedrock-runtime), Claude Models on Google Cloud (Anthropic managed), Claude Models on Google Cloud (Google managed) and Microsoft Foundry. In Managed Agents it is in beta, on the Claude API and Claude Platform on AWS.